Two kinds of failed consultation keep appearing in a family-history research agent. One shows up after the agent has asked the stronger model for help several times in one go, and the other after it has read piles of transcribed parish records.

Both are limits in Claude's advisor tool (beta, header `advisor-tool-2026-03-01`), where an executor model consults an advisor model. The `error_code` in the `advisor_tool_result_error` separates them.

`max_uses_exceeded` means the turn spent the `max_uses` allowance set on the tool definition. Any later advisor call in that turn gets the same error. A turn can span several requests; only when resuming with a Resumable Messages (beta) token does the cap apply per request.

`prompt_too_long` means the transcript is bigger than the advisor model's context window, which fits the records-heavy sessions.

Neither fails the request, and the executor carries on without further advice.